The Zoho CRM connector, according to its Claude marketplace listing, is ideal for three groups of users. Sales teams are the first, where they want faster lookups and cleaner data. Sales operations teams running bulk updates are the second. The third group is CRM admins and developers who configure modules, fields, layouts, and automation.